The statistical-analysis skill from Anthropic's Data Analyst plugin supplies three formulas for growth rates. Simple growth divides the change by the previous value. CAGR takes the ratio of the ending value to the beginning value, raises it to one over the number of years, and subtracts one. Log growth takes the natural logarithm of current over previous, and the skill says it is better for volatile series.

```
Simple growth: (current - previous) / previous
CAGR: (ending / beginning) ^ (1 / years) - 1
Log growth: ln(current / previous)  -- better for volatile series
```